A `max_tokens: 0` keep-alive, the idle-time request that refreshes a Claude prompt cache entry, follows the same rejected combinations as cache pre-warming. On Claude Fable 5.2, Claude Fable 5.1, Claude Mythos 5.2 and Claude Mythos 5.1, three of them can come up: `stream: true`, structured outputs, and Message Batches. Forced `tool_choice` and `thinking.type: "enabled"` are not a new concern, because those settings already return 400 errors on these models.